"Retrieve local session messages" is the Claude Compliance API endpoint that reads the transcript of one local session. The session is chosen through the `local_session_id` path parameter, and the path ends in `/messages`:

```
GET /v1/compliance/apps/sessions/local/{local_session_id}/messages
```

By default the transcript comes back oldest-first, so the earliest messages of the session appear before the later ones.